Firmware engineers at a drone maker chat with an agent that reviews test logs and only sometimes needs GitHub. All of the GitHub MCP server's tool definitions ride along on each Claude API request anyway, billed as input every turn.

The whole toolset can be deferred, meaning loaded only when needed, with one setting on the MCP connector:

```text
default_config: {defer_loading: true}
```

When Anthropic deferred a public GitHub MCP server's toolset this way on an earlier model, the run cost dropped and accuracy stayed the same.

The setting needs a partner. In Anthropic's runs where the toolset was deferred and the request included no tool search tool, not one run called the server's tools. The developer should add tool search in the same change that defers the toolset, then confirm that the agent still reaches GitHub.